From Claude's side, a browser call skipped after a failure looks the same regardless of which code runs the loop. The reply is a `tool_result` with `is_error` set to true, the skipped call's `toolset_name`, and the text "Not executed: an earlier action in this turn failed." A developer who handles requests directly with the beta browser toolset, in the Python or TypeScript SDK, writes that reply by hand. The identical reply is sent by the SDK's tool runner.